A developer has just handed Rosa, the office's workspace administrator, a freshly made Vercel access token with the note "please give this to Claude." Rosa doesn't want to drop it into a chat message and isn't sure which settings screen takes it.

The place for it is a Claude Tag connector, which lets Claude check Vercel deployment status and logs. Rosa follows these steps:

1. Go to Organization settings > Claude Tag > Claude's connectors (`https://claude.ai/admin-settings/claude-tag?access=connectors`).
2. Click Add and select Vercel.
3. Fill in the connect form, entering the token under "Claude's access token". Allowed websites is preset to `api.vercel.com`.
4. Click Connect to save the connector.

One caution applies before step 4. The first credential added for a service from that tab is on in every workspace and channel as soon as it is saved, so any narrower reach should be considered first.